Separating an identity from the credentials that prove it helps an organization trace its Claude API workloads. When every workload authenticates under a name, reviewing which workload acted as which identity gets easier. A workspace API key is itself the credential, so it differs in kind from an identity that holds credentials. In an Anthropic organization, the named non-human identity that holds credentials is the service account, with an ID of the form `svac_...`.